The optional `diffs` object on a `Variant` (one version compared in a hillclimb/v2 eval report) contains two arrays whose entries pair a `rel_path` with a `unified_diff`. `incremental` compares vN with vN-1 and comes from change.patch. `cumulative` compares vN with the baseline and is recomputed from snapshots.

```ts
diffs?: {
  incremental: [{ rel_path: string, unified_diff: string }],
  cumulative:  [{ rel_path: string, unified_diff: string }],
}
```